The managed policy CLAUDE.md is the org-level version of the guidance file that Claude Code loads at launch. The organization's platform team controls it. An individual user cannot exclude it, so org policy is always in play. Managed policy is one of four CLAUDE.md locations, alongside user, project and local, and Claude loads it together with the files in those other three places.